Request headers on a Claude API telemetry destination, an OTLP endpoint that receives OpenTelemetry spans, can carry credentials such as an `authorization` value. Four limits apply to them:

| Limit | Value |
| --- | --- |
| Request headers for each destination | 20 |
| Length of a header name | 128 bytes |
| Length of a header value | 4,096 bytes |
| All header names and values together | 16,384 bytes |